If a conversation moves to an unlinked account, some earlier reasoning may be dropped, with no charge for it and no failure caused by the drop. This happens to thinking blocks written by Claude Haiku 5.5, Claude Sonnet 5.5, Claude Sonnet 5.6, Claude Opus 5.6, Claude Mythos 5.2 or Claude Fable 5.2, which are usable solely in the originating account or one linked to it. Each platform determines what counts as that account. This is the account tie in Claude's preserved thinking.